**Q: What is `condense_part.md` in the Clinical Trial Forecast skill for?**

A: It is a prompt template for shortening a report. The file, `clinical-trial-forecast/prompts/condense_part.md`, is in Anthropic's GitHub repository anthropics/life-sciences. It belongs to the Clinical Trial Forecast skill, which estimates the probability that a registered clinical trial meets its goal. The template asks Claude to condense one part of a report on a given indication and asset to a hard word ceiling, and tables count toward that ceiling. Placeholders such as `{{indication}}`, `{{asset}}` and `{{max_words}}` hold the details. The prompt opens with this line and a slot for a style guide, which wins any conflict with the instructions below it:

```
READ FIRST — the style guide below overrides any conflicting instruction in this prompt.
{{style_guide}}
```